# Between approval and exchange: what can change

Linking a customer's Claude organization for billing through Claude Platform OAuth (beta) spans several steps, and the state of the world can shift between them.

It begins with a pushed authorization request (PAR), which yields a single-use `request_uri`. If that value has expired or been used, `auth.claude.com` shows the person an error page and never sends the browser back to you. The remedy is a fresh pushed request.

When the approval step fails, the browser returns to your redirect URI with `error`, `error_description`, `state`, and `iss` in the query string. `access_denied` means that the person said no or can't approve. `server_error` means that `auth.claude.com` failed, so ask the person to try again. `user_profile_already_linked`, the one redirect error outside standard OAuth 2.0, means that the organization is already tied to your app through a different user profile, or the profile through a different organization.

A successful approval gives you a code, but several events can still spoil the exchange at the token endpoint:

- The profile or organization gets linked another way in the meantime, and `user_profile_already_linked` comes back.
- The approver signs out, or the code expires or was spent earlier, and the result is `invalid_grant`.
- The `billing:attribution` scope is removed from your app. The exchange returns `invalid_scope` and consumes the code.

Two more causes of `invalid_grant` exist. A customer whose connection has a refresh token might approve again with the same scopes. Your request might also carry a `redirect_uri` or PKCE `code_verifier` that doesn't match the code, and that mismatch uses the code up.

`invalid_scope` has two further causes: requesting a scope that the app isn't allowed, and including `scope` when refreshing a billing connection.